An airline's crew-rostering tool gets two kinds of question. "When does my shift start?" needs an immediate reply, while "rebuild Tuesday after three sick calls" needs careful reasoning. The developer has been adding "think harder" or "be quick" to prompts and wants proper controls.

Claude Models on Google Cloud (Anthropic managed), Anthropic's Claude API accessed through a Google Cloud project, has them. Thinking is available in its adaptive, extended, interleaved and preserved forms, and turning thinking off is supported. Effort and fast mode are available too.

Four related features are in beta: progress updates and thinking titles, which belong to thinking, plus per-message effort and task budgets. Being offered on the platform doesn't settle which models support a feature, so the developer checks Availability on each feature's page before wiring a control to the model that the tool uses.